Cloud environments in Claude Managed Agents (beta) put five categories of data with Anthropic: conversation history, tool results, skills, memory stores, and the sandbox's files and state. A self-hosted sandbox removes only the last category. Its files and processes remain on your worker, the program you run to execute tool calls, while the other four still reach Anthropic.